**Our deploy script overrides `RoleDigest`, and now the EFS test can't assume the verify role. Will deleting the CloudFormation stack clean everything up?**

No, a deleted stack leaves its bucket and KMS key behind, and you need to check it first. This applies to customer-owned Amazon S3 storage for Enterprise Frontier Safeguards (EFS, in beta). In the AWS CloudFormation console, open the stack that deployed successfully. Read **Created time** under **Stack info** and `BucketName` under **Outputs**.

Only when **Created time** matches your first deploy for this bucket should you delete the stack. Then remove the unused bucket, plus any failed stack carrying the name from the Claude Console's **Connect storage** command. Finally, run that command with the dialog's own file. An older stack must not be deleted.